On Claude Models on Google Cloud (Anthropic managed), Organization Admin means a person who holds `roles/claude.admin` on a particular Google Cloud project: the one whose organization will use the bucket. In customer-owned storage setup for Enterprise Frontier Safeguards (EFS), a beta feature, this person gets the setup file from the Claude Console and connects the Google Cloud Storage bucket that keeps a workspace's Sealed Safety Data.